**Q: Quick way to check that my machine can reach the API before I blame Claude Code? I switch between a Mac and Windows PowerShell.**

Send a request to the API host from the same shell you use for Claude Code. On the Mac, run:

```bash
curl -I https://api.anthropic.com
```

In Windows PowerShell, call the executable by its full name so that the built-in `Invoke-WebRequest` alias isn't used in its place:

```powershell
curl.exe -I https://api.anthropic.com
```

This confirms whether you can reach `api.anthropic.com`. If `curl` succeeds and Claude Code still fails to connect, the cause is usually something between the runtime and the network, not the network itself.